Model generation is a factor in diagnosing Claude structured outputs, the feature that makes output follow a JSON schema. Some causes of problems differ on Claude 5.5 and earlier models. One example involves enums, the schema's fixed lists of allowed values, where a value can have different capitalization. Note the model of a failing request before choosing a fix.